`$accumulator->message()` in the Anthropic PHP SDK returns the message that a `MessageAccumulator` built from a Claude API stream, including parsed input for each tool call. The parsing has one failure case to plan for: if the streamed tool input is not valid JSON, the message holds empty input for that call. An application therefore validates the input first and executes the tool only when the check passes.